Ask first who else reads your OAuth metadata. Once tunnel hostnames are written into the authorization server's document and the MCP server's document, any client on your own network gets them too and can't sign in; Claude Code on a member's computer is one example. Organizations with such clients should set **Tunnel OAuth configuration** on the connector instead. Editing both documents, after routing the authorization server through the Claude Enterprise MCP tunnel, is the method called split metadata.